**What is Claude Managed Agents, and when does it beat the Messages API?**

*I keep seeing this name. My feature kicks off a lengthy task and the user checks back later. Relevant to me, or should I stick with the Messages API?*

It's relevant. Claude Managed Agents is an agent harness that comes pre-built and configurable, and it runs in managed infrastructure. Its strengths are long-running tasks and asynchronous work, and a lengthy job whose result the user collects later is both of those. For that kind of workload it is the better fit of Anthropic's two ways to build with Claude.

The Messages API, the other way, provides direct model prompting access. Prefer it when your priority is a custom agent loop or fine-grained control.